**We run Claude on Google Cloud's Agent Platform, and I'd love to see which encryption keys and buckets are set up for one particular customer's profile. Is there a call for that?**

There is. The Get Google-Managed Data Controls endpoint in the Claude API's beta User Profiles API returns a user profile's encryption keys and storage buckets for Claude on Google Cloud's Agent Platform, along with each region's status:

```http
GET /v1/user_profiles/{user_profile_id}/providers/google/data_controls
```

Put the ID of the customer's user profile in place of `{user_profile_id}`. Changes go through a `POST` to the same path, which is the Update Google-Managed Data Controls endpoint.